**What knobs do admins get for app updates in a third-party Claude Desktop deployment?**

Claude Desktop on 3P has seven managed-configuration keys for updates. They are in the Telemetry & updates category, and every one of them also works with the Admin Console. Here is each key with its name in the app:

- `disableAutoUpdates`: Block auto-updates
- `installedUpdateEnforcementEnabled`: Restart to apply installed updates
- `installedUpdateEnforcementHours`: Installed-update enforcement window
- `autoUpdaterEnforcementHours`: Auto-update enforcement window
- `autoUpdaterIdleRestartHours`: Auto-update hold while Claude is in front
- `updateViaUpdatesHost`: Check for updates on releases.claude.com
- `releaseChannel`: Release channel

Watch the two enforcement windows, since their names are close. The key that starts with `installedUpdate` is the installed-update window, and `autoUpdaterEnforcementHours` is the auto-update window.